**A CLAUDE.md line that seemed redundant**

With a skill and a hook keeping `pii`-tagged fields out of logs, a CLAUDE.md rule against logging request or response bodies appears unnecessary. An insurer scenario in Claude Academy's AI-native SDLC playbook removes it. The Claude Code eval run logs a full response, and the policy script passes because the free-text `next_step` field is untagged.

```text
FAIL status-no-pii-in-logs (4/5 checks)
     failed: no response body in logs
       status for claim 'C-1001': returned {'status': 'in_review', 'next_step': 'Call A. Customer on 555 0100', 'expected_date': '2026-07-01'}
```

The merge check fails and the rule goes back into CLAUDE.md before the merge, thanks to the check named "no response body in logs".